**What is Rocket.new, and what does it actually make?**

Rocket (Rocket.new) is a small software company based in India that builds its product on the Claude Platform. You give it one prompt in natural language, and it generates a website or web application from that. The output is meant to be a whole site: multiple pages, working forms and navigation, with the design decisions already made. This differs from tools where the user refines a rough draft over many rounds, because Rocket aims to deliver the finished product without requiring that iteration. Anthropic features the company in a customer case study on claude.com.